On `anthropic_beta_claude_tag_slack_channel`, the `slack` argument can't be updated in place: a new value makes Terraform replace the resource. The old channel is taken out of Claude Tag, irreversibly. The new channel is affected too if it's already set up, because the apply behaves like any first apply and clears whichever of `enabled`, `instructions`, `model`, `environment_id`, and `guest_policy` you leave out. Claude Tag's API is in beta and open only to Claude Enterprise organizations.